Engagement metrics and user counts over time, per-community statistics, performance reviews and survey results are the kinds of platform data that Claude can query for an organisation the user belongs to. Tools named `get_survey_report`, `get_performance_report` and `get_analytics` are available for this reports and analytics work. They ship in the Oneteam connector, which gives Claude native access to the Oneteam Employee Experience Platform.